`limit` sets the most sessions that one response from the Compliance API remote session list (`GET /v1/compliance/apps/sessions/remote`, Claude Enterprise only) can hold. Its default is 100 and its maximum is 500. Under the default ordering, `order_by=created_at`, the newest sessions come first. When the response's `next_page` is not `null`, more results remain, and the client sends that value as the `page` query parameter on its next request.